Wei is an IT consultant who sets up Claude for several client organizations. He notices that the switch for passing saved workflows between coworkers is already on at some clients and off at others, though nobody remembers changing it.

The saved workflows are skills, and the defaults depend on the organization. The Skill sharing toggle is on by default for Team plans and for Enterprise plans that haven't set a skills preference. For organizations with HIPAA readiness or other regulated configurations, both skills and skill sharing are off by default, and an admin can enable them.

Two further toggles, "Share with organization" and "Share with groups," are also off by default. Wei asks each client's owner to review the toggles in Organization settings > Plugins & skills, on the "Policy" tab.